**Worked example: giving a connector a workflow in a Claude plugin**

Example Corp runs an MCP server at `mcp.example.com` that offers Claude tools such as `create_report` and `get_policy`. The server is already listed in Anthropic's directory as a connector. Tool names alone leave Claude to work out the expense workflow, so the company builds a plugin, a folder that pairs the server with a skill telling Claude when and how to use the tools.

First comes `.mcp.json` at the plugin root. It repeats the URL from the directory listing, so a person with both the connector and the plugin sees a single set of tools.

```json
{
  "mcpServers": {
    "expenses": {
      "type": "http",
      "url": "https://mcp.example.com/mcp"
    }
  }
}
```

Next comes the skill, saved as `skills/file-expense/SKILL.md`:

```markdown
---
name: file-expense
description: File an expense report. Use when the user mentions a receipt, reimbursement, or expense, or asks to submit spending for approval.
---

To file an expense:

1. Ask for the receipt if the user hasn't attached one, and read the amount, date, merchant, and currency from it.
2. Call the expenses connector's `create_report` tool with those fields. Default the category from the merchant type; ask only if it's ambiguous.
3. If the amount is over the user's approval limit (check with `get_policy`), add their manager as approver before submitting.
4. Reply with the report number and its approval status. Don't paste the full API response.
```

The `description` lists user situations because Claude reads that line to decide when to load the skill. The numbered steps supply the sequence, step 2 sets a default, and step 4 defines good output.